**Is Claude's token counting HIPAA eligible?**

*I figured HIPAA eligibility on Claude Platform wouldn't extend to a helper feature like token counting. Am I right?*

That assumption is mistaken: token counting on Claude Platform is eligible for HIPAA readiness. Token counting is the feature that returns an estimate of a message's input tokens before you send the message to Claude, and its HIPAA status is Eligible for the `/v1/messages/count_tokens` endpoint.

HIPAA is tracked separately from zero data retention (ZDR), the feature's other data handling status. Token counting is eligible for both. The ZDR status carries a note that restrictions apply to Covered Models, while the HIPAA status is given simply as Eligible.